`allow`, set in `managedMcpServers[].toolPolicy` of a `policy-only` entry or in `orgPluginSettings[].tools[].permission`, began removing the prompt for a plugin's MCP server that Claude Code runs in Claude Desktop v6.28899.2 (2026-11-19). This holds only in Chat and in Cowork's Manually approve mode, scheduled tasks included, and the plugin must come from `allowedPluginMarketplaces`. Use the server's exact name, which `allow` then covers in every such plugin. A `"*"` tool entry also covers write tools, and a wildcard `ask` or `blocked` outranks `allow`. An `allow` already set takes effect on update. Some other settings can still leave the prompt.